Before any valuation multiple can be computed for a peer company, its market value has to be established. Share price times shares outstanding gives market cap. Adding debt, minority interest and preferred stock and subtracting cash turns market cap into enterprise value. Total debt less cash and equivalents is net debt. Besides the current price and share count, the analyst collects the latest fiscal-year financial statements, consensus estimates for the next twelve months (NTM) and historical growth rates. This is the financial-information step of trading comps in `valuation-methodologies.md`, the initiating-coverage skill's reference in Anthropic's anthropics/financial-services repository.